An `exhausted` error, meaning a `session.error` event whose `retry_status` has the type `exhausted`, ends scripts when its cause is that the thread isn't allowed to run or isn't allowed to use its model. This rule holds for Claude Managed Agents sessions with async tools (beta). Such an error isn't a stop, so the usual behavior of scripts staying open does not apply. The server ends the thread's scripts and closes their calls.